**I want Claude Code's diffs in the terminal instead of PyCharm's viewer, but I can't find any option for it in `/config`. Where is it?**

The option is called **Diff tool**, and `/config` lists it only while Claude Code is connected to the IDE. If it's missing, start `claude` from the JetBrains terminal, or run `/ide` first when you're working in an external terminal.

Once connected, Claude Code opens its code changes in the JetBrains diff viewer. To change that, run `claude`, enter `/config`, and choose a value for **Diff tool**:

- `auto` shows diffs in the IDE.
- `terminal` keeps them in the terminal.

You want `terminal`. The underlying Claude Code setting is named `diffTool`. This choice lives in Claude Code's own settings, which you reach through `/config`.